**Drafting a memo for PE deal approval**

When a private equity (PE) deal goes before an investment committee (IC) for approval, the due diligence findings, the financial analysis and the deal terms can be brought together in a single structured memo. Synthesizing those three inputs into a professional, IC-ready document is the job of a skill in the Valuation Reviewer plugin, which is listed in the Claude marketplace on claude.com. The skill is named `ic-memo`.